# Worked example: laying out three tasks with a fading scaffold

This example builds the task blocks of one tier worksheet in `differentiation.json`, the file from which the `k12-lesson-differentiation` skill (anthropics/k12-teacher-skills) makes a teacher plan and three tier documents. The tasks are already registered in the file's `shared` block as `t1`, `t2` and `t3`.

```json
[
  {"type": "labeled", "label": "Before Task 1", "text": "…"},
  {"type": "from_shared", "key": "t1", "label": "1"},
  {"type": "workspace", "size": "med"},
  {"type": "labeled", "label": "Before Task 2", "text": "…"},
  {"type": "from_shared", "key": "t2", "label": "2"},
  {"type": "workspace", "size": "med"},
  {"type": "from_shared", "key": "t3", "label": "3"},
  {"type": "workspace", "size": "med"}
]
```

**One key per task.** Tasks are pulled singly so that a scaffold can sit beside the task it supports. The `from_shared` block with key `t1` and label `1` renders Task 1 as a numbered item.

**Strict order.** A task gets at most one scaffold block, placed directly before it with nothing in between. If Task 1 needed two supports, they would be merged into the single labeled block; two "Before Task 1" blocks are not allowed, and neither is a scaffold placed after its task.

**The fade.** The sequence expresses the R7 fade pattern. Task 1 has a scaffold block, the one for Task 2 is lighter, and later tasks such as Task 3 have none.

**Room to answer.** A `workspace` block follows every task. The same is required after each other prompt students answer: the exit ticket, Reflect, If you finish early, and any tier-only extension.

On the Word path the renderer sizes these spaces by grade, so `height_pt` is omitted above. It is added only when the default is too small, with 130–150 for full written explanations and exit tickets and 90–110 for short extension questions.